# Troubleshooting: RAG Answers Drawn from the Wrong Part of a Document

**Applies to:** RAG (Retrieval Augmented Generation) pipelines that retrieve chunks, or pieces of documents, and insert them into prompts for Claude on Google Cloud's Vertex AI.

**Symptom.** A user asks "How many bugs did engineers fix this year?" about a document that covers both software engineering and medical research. The answer discusses medical research.

**Likely cause.** The medical section uses "bug" in another sense, and poor chunking let that passage be retrieved in place of the engineering one. Chunking is one of the most critical steps in a RAG pipeline: a weak strategy puts irrelevant context into the prompt, and completely wrong answers can follow.

**What to inspect.** Look at the chunks themselves, particularly if the pipeline uses size-based chunking, which divides text into pieces of approximately equal character or word count. That method is easy to implement and reliable across document types, but it has two known downsides:

- Words are cut off in the middle of sentences.
- Chunks lose important context, such as the section header that says what the content is about.

**Fix.** Add overlap, so that each chunk includes some characters from the chunks beside it. This keeps more context intact and prevents abrupt cutoffs.

**If the problem persists.** Treat chunking as an iterative process. Test the current simple approach on your specific documents and use cases, then refine it based on what you observe, until it works reliably for your data and requirements.